The skill-development skill in Anthropic's plugin-dev toolkit supplies a validation checklist to work through before finalizing a skill for a Claude Code plugin. Its items fall into five groups: structure, description quality, content quality, progressive disclosure and testing. Progressive disclosure here means keeping core concepts in SKILL.md and placing detailed material in separate folders such as `references/`.